# Briefing: Anthropic's 2026 Agentic Coding Trends Report

**What is the document?**
It is an Anthropic guide on claude.com, listed as a 25-minute read. Its subject is agentic coding, meaning software development done with AI coding agents.

**What does it set out to do?**
The report makes predictions for 2026. It identifies eight trends that Anthropic expects to define agentic coding in that year.

**Where do the predictions come from?**
Anthropic says that its own experiences working with customers inspired them.

**What starting point does the report describe?**
It opens with 2025. During that year, according to Anthropic, coding agents stopped being experimental tools and became production systems, shipping real features to real customers.

**How are the eight trends organized?**
Anthropic sorts them into three categories. Foundation trends are those the company believes will reshape how development work happens. Capability trends look to expand what agents can accomplish. Impact trends are the ones Anthropic anticipates will affect business outcomes and organizational structures.

**Which statements are forecasts and which are reports of the past?**
The shift from experiment to production is presented as something that took place in 2025. The trends in all three categories concern 2026, and Anthropic frames them with words such as "predict," "believe" and "anticipate," so they should be cited as the company's expectations.